**Focused custom skills**

A focused skill is a custom skill for Claude that covers one workflow. The recommended practice is to create a separate skill for each distinct workflow instead of packing them all into one `SKILL.md`. Two reasons support this. Several focused skills combine better than a single large one, and Claude is able to use more than one skill within the same conversation.